**`mcp-inspector` launcher**

`mcp-inspector` is the binary that `npx @modelcontextprotocol/inspector` runs. It is a thin launcher for the clients of the MCP Inspector, the testing tool for Model Context Protocol (MCP) servers, and it owns just two things. The first is the mode flag, which is `--web` (the default), `--cli` or `--tui`. The second is `-h` / `--help`. At most one mode flag is allowed, and passing two produces this error:

```
Specify at most one of --web, --cli, or --tui.
```